**If Anthropic's CDN were compromised, would our MCP tunnel traffic stay private?**

My understanding was that in Claude Enterprise the content delivery network can't see inside the tunnel, so a breach there wouldn't matter to us.

**Answer:** That protection applies to a CDN that only forwards or logs the hop between Anthropic and your proxy. A compromised CDN can do more.

It can steal both tunnel tokens in transit: the connect token, which authenticates the tunnel client, and the setup token. Alternatively, it can steal an Owner's claude.ai session, and an Owner can create both tokens. The tunnel's TLS session doesn't prevent such a CDN from adding its own certificate authority (CA) and receiving your requests, since Anthropic verifies a proxy against the tunnel's CA certificates.